In the results sheet for a subtitle-translation service on the Claude API, every row is labeled "setup", whether it records a model swap or three small tweaks enabled at once. Reviewers cannot tell which rows belong to which stage of the speed testing.

The measured latency search uses two separate words. A configuration is one choice of model, effort and thinking taken together; these three are swept jointly after caching has been measured. A combination is a set of the other changes switched on together. Those other changes are first measured once each, and combinations of them are then tried on the best configurations only.

The developer relabels accordingly. A row that fixes a model, an effort level and a thinking setting is a configuration. A row that enables three of the other changes on top of a leading configuration is a combination.